Two administrators at a research lab, Aiko and Ben, each changed Claude's GitHub access on the same afternoon. Aiko added `acme/api` to the write list. A minute later Ben sent his own write list, prepared that morning, and Aiko's addition was gone.

Both had called Update Bundle Repositories, the beta Claude Tag API endpoint at `POST /v1/organizations/claude_tag/bundles/{bundle_id}/repositories`, on the same Bundle. A Bundle grants Claude write or read-only access to GitHub repositories, and when two updates change it, the later of the two wins. Since `repositories` is a whole replacement list, Ben's version without `acme/api` became the result.

To repair it, one of them sends `repositories` again with both sets of entries. A request that only needs to change `read_only_repositories` can leave `repositories` out, and the write list then stays unchanged.